**When no rubric can be written**

"Does this legal brief demonstrate sound reasoning?" is a question that resists being turned into criteria for a judge model. For outputs like that from a Claude-powered application, a hundred model-graded cases may be less valuable than a few reviewed by a person. The eval then selects a small set for manual grading and accepts that it cannot run as often. This approach is called a human spot-check.